An engineering director wants to hand off a long coding job at the end of the day and go home. Before trying it, he looks for the opinion of someone who has compared many model generations on such work.

Silas Alberti is one such person. He is SVP of Research at Cognition, and his team trains and tests the models behind Devin, the company's AI software engineer. According to a claude.com article dated July 10, 2026, Alberti has tested nearly every Claude model inside Devin, and Claude Fable 5 was the first he would trust to leave running overnight. His experience backs the judgment: on some tasks he told Claude Fable 5 to keep working until he woke up, and found it had worked for eight hours straight while making real progress.